**`anthropic-org-<ORGANIZATION_UUID>=true`**

`anthropic-org-<ORGANIZATION_UUID>=true` marks a Google Cloud KMS key with the Anthropic organization that will use it as a customer-managed encryption key (CMEK) for Claude. The placeholder is replaced with the Anthropic organization ID, written in lowercase and stripped of its `org_` prefix. New keys can receive the label at creation. An existing key is also usable, provided the label is added to it first.